**I figured anything marked "verified" in Claude's connector catalog has been security-audited by Anthropic. Is that right?**

That assumption is mistaken. The Connectors Directory, Claude's catalog of MCP servers, holds two kinds of entries: verified connectors and community connectors. Verification is not a security audit, so the verified label shouldn't be read as one. What both kinds share is the set of rules they fall under. Every connector in the directory, verified or community, is subject to the Anthropic Software Directory Policy and the Anthropic Software Directory Terms.